If you add `session.status_idled` to a Claude Managed Agents (beta) webhook endpoint today, events of that type emitted yesterday with no subscriber will never reach you. Nothing is backfilled, which is why subscriptions should be in place before the events matter. Delivery depends on whether an endpoint was subscribed to the event's `data.type` at the instant the event was emitted; that rule is the subscription scope of webhooks.